**Q: A colleague told me an agent writes most of the code that goes into pull requests at Anthropic. That sounded like an exaggeration, but is it true, and how do they keep it safe?**

Your colleague is right. As of July 2026, more than 50% of all code submitted for pull requests at Anthropic was authored by the company's internal version of a Claude Tag-like system. Claude Tag is Anthropic's shared workspace agent, which teams tag in places like Slack. The figure comes from Deputy CISO Jason Clinton in "Zero risk isn't the job: a CISO's guide to agentic AI." He says the primary reasons Anthropic can run this safely are that all of it happens in ephemeral VMs (temporary virtual machines) separated from production keys and accounts, with a human review before anything lands.